A developer of a homework-help chat currently leaves whatever Claude streamed on the screen and marks it done. She wants the app to react differently to a finished answer, a cut-off one and a declined one.

The `stop_reason` of a streamed Messages API reply gives her that distinction. In the Anthropic Python SDK she reads it from `stream.get_final_message()` after the loop over `stream.text_stream` ends, where `stream` comes from `client.messages.stream()`. Four values matter most:

- `end_turn`: Claude finished the reply.
- `max_tokens`: the reply hit the length limit in the request and is incomplete.
- `refusal`: Claude declined to respond, so the app should discard the text and clear it from the screen.
- `None`: the stream ended early, and the app should handle it as an interruption.

The check is needed even when no error was raised, because a stream can end without one and still be incomplete.